**Q: I'm new to clinical text extraction and came across "assertion flattening" in the clinical-note-extract skill. What does it look like in practice?**

Assertion flattening is failure mode 5 in the `failure-modes.md` catalog of Anthropic's clinical-note-extract skill (anthropics/healthcare repository). A mention is extracted, but what the note asserted about it is lost or distorted. The catalog gives four examples:

- "Watch for nausea" is extracted as nausea-present.
- "No chest pain" is extracted as chest-pain-present.
- "Mother had breast cancer" is extracted as the patient having breast cancer.
- "Started on lisinopril for hypertension" is extracted as hypertension caused by lisinopril.

The skill prevents these errors with Rule 6, classify assertion. Findings in its records carry three independent axes: `presence`, `temporality` and `experiencer`.